**Zoom GraphQL beta: what are the catches?**

The GraphQL reference in the partner-built Zoom plugin (in `anthropics/knowledge-work-plugins`) lists four limitations. On coverage, not all REST endpoints are available through GraphQL. On stability, the API is in beta and its features may change. Access requires an explicit beta signup, which is at https://beta.zoom.us/key/GRAPHQL. The fourth concerns documentation, which is less comprehensive than the documentation for Zoom's REST API. The plugin recommends REST when you need all 600+ endpoints or when production stability is critical.